At an engineering consultancy, Helen tries to switch staff to a different stored build of their proposal-writing Plugin and gets HTTP 400. A build she switched to last month carried a scan warning and went through, so she wonders where the line is.

The Update Plugin endpoint of the Claude Plugins API, `POST /v1/organizations/plugins/{plugin_id}`, sets which version members are served, and it checks the version's content scan when the organization has content scanning enabled. It refuses the version with a 400 and `error_code` `scan_failed` when `content_scan.status` is `errored`, or when `content_scan.assessment` is `fail` or `unknown`. An assessment of `warn` is accepted, which is why last month's change succeeded.

Helen needs to pick a version that the scan does not block, remembering that a successful call pins it and pinning cannot currently be undone. The API serves Claude Enterprise organizations only, excluding those with HIPAA readiness enabled.